Several managers at a co-working space adjust the front-desk assistant through an admin page. To stop them from overwriting one another, the developer built a home-made "someone is editing" flag, which people forget to release.

Claude Managed Agents offers optimistic concurrency on agent updates, meaning a write succeeds only if nobody changed the agent since it was read. It is switched on by sending the optional `version` field, an integer of at least 1, in `POST /v1/agents/{id}`:

```json
{"version": 5, "system": "You are the front-desk assistant. Mention the new meeting room."}
```

If 5 is no longer the agent's current version, the call returns a 409. The admin page then re-reads the agent with `GET /v1/agents/{id}` and retries with the fresh `.version`. Supplying `version` is the recommended default and fits interactive callers like these managers. Without it, the update applies unconditionally.